**client-reporting (OG Ads Manager)**

`client-reporting` is a component of OG Ads Manager, a plugin in the Claude marketplace, and it produces marketing reports with Opus Growth. The listing names several outputs: a designed PDF across all connected platforms, a live Looker Studio (Data Studio) dashboard, a shareable white-label Google Ads page and agency roll-ups.